`set-follow-up-reminders`, one of the skills in MakeBox's Lead Follow-Up for GoHighLevel plugin, adds follow-up reminders as tasks on GoHighLevel contacts. Each task gets a clear title, a date and a time. The skill is for when someone wants the next follow-up with one or more leads planned, or wants no lead forgotten.